**Q: I updated Claude Code in late July 2026 and my Opus sessions seem to be on a different model. When did the default change?**

That was Claude Code 2.1.219, released July 24, 2026. It added Claude Opus 5, whose model ID is `claude-opus-5`, and made it the default Opus model in Claude Code. Claude Opus 5 came with a 1M context window, and its fast mode was priced at $10/$50 per Mtok (million tokens). To see whether your install is 2.1.219 or later, check the version:

```
claude --version
```